**Reusing one well-stocked VM for many desktop runs**

A shared VM with saved logins, a mounted host folder and a full set of applications is the wrong home for a Claude desktop agent. Unless the machine is throwaway, give every session its own minimal-privilege container or VM, strip out credentials and host mounts, and install just what the task calls for. Your API-calling program doesn't belong in there either, so run it outside. For the beta computer toolset in the Python and TypeScript SDKs, this practice is desktop isolation, the first of five safety steps.